**Let members create skills** is an administrator setting in Claude for Government. It controls whether members can create or upload skills of their own in Claude Desktop. A skill is a set of instructions, with optional scripts and resources, that Claude loads when a task matches it. The setting covers both routes, writing a new skill and uploading a skill file.